Separating the time spent investigating a supplier escape from the time spent handing off to sourcing takes a timestamp between detection of the escape and issue of the RFQ (request for quotation). That timestamp records the supplier-caused determination and is taken when the flag is raised for approval. It is easily left out and cannot be rebuilt later, and if it is missing the two durations merge into a single figure. In Chain 5 of the Claude for Manufacturing plugin, the job of stamping it falls to `root-cause-capa`.